**Do the old replies need rewriting?**

A ski resort's snowmaking planner has years of tool-handling code. Successes carry no flag, and errors set `is_error: true`. Anneliese is adding one slow forecast tool that finishes later, and she wonders whether every old handler must change its format.

None of them has to. The Claude API's `tool_result` block has a `status` field, used by async tools, and two of its values match what she already sends. A block with neither `status` nor `is_error` means the same as `status: "completed"`. A block with `is_error: true` means the same as `status: "failed"`.

The trap is a half-finished migration that adds the new field beside the old one. One block can't hold both `status` and `is_error`, whatever their values, so even `"status": "completed"` with `"is_error": false` is ruled out. When she converts a handler to `status`, she removes `is_error` from it.